**`reply_mode` is a channel-only setting in the Claude Tag API**

`reply_mode`, the setting that controls when Claude replies in Slack, is the one channel setting that a workspace doesn't take in the Claude Tag API. Every other channel setting also applies to a workspace: `enabled`, `instructions`, `model`, `environment_id`, and `guest_policy`. Some values aren't available in every channel or organization. The Claude Tag API is in beta and available to organizations on a Claude Enterprise plan.